After an Inference hooks denial, where a Claude Enterprise organization's AI security server rejects a message, users of claude.ai, Claude Desktop and the mobile apps have two ways forward. They can edit the denied message or one that came before it, or they can start a new chat. Sending a corrected copy as a new message isn't the remedy. Attachments need attention on the web and in Claude Desktop, where an edit resends them unless the user removes them.